**Claude Code Beyond Software Teams: The Healthcare Case**

Claude Code is a tool associated first with software development, but Anthropic also presents it to an audience of clinicians. The on-demand webinar "Claude Code for Healthcare: How Physicians Build with AI" shows tools that healthcare workers have built for patient care using Claude Code.

The webinar rests on a claim that Anthropic makes on the event's page: "The capabilities that make Claude Code effective for software development also map well to clinical and scientific workflows." In Anthropic's view, then, the strengths that serve programmers carry over to work in medicine and science.

The people shown doing the building are healthcare professionals. The webinar presents Dr. Graham Walker and Dr. Michał Nedoszytko as examples of practitioners who create clinical applications without extensive coding backgrounds. They work with Claude Code and also with Claude Cowork, which the webinar page calls "the latest."

Alongside the physicians' work, the program includes an open Q&A with Anthropic's Claude Code team. That segment is for technical questions about applying Claude Code in healthcare environments. Daisy Hollman of the Claude Code team at Anthropic is one of the three featured speakers. Anthropic says that viewers will leave with insights and concrete examples of how to get started building.